**What the lead's tool calls added up to in the sample run**

One call started three helpers, one checked on them, three gathered their reports, and one dismissed them. Those were the lead agent's calls in the sample output of the Claude Cookbook's async subagents recipe (June 2026), which uses the Python SDK and is configured for `claude-opus-4-8`. The tally reads:

```
lead: 3×wait_for_message, 1×create_subagents, 1×get_status, 1×kill_subagents
```

The opening `create_subagents` call returned `spawned: helper1, helper2, helper3`. In order, these calls trace the full lifecycle that the recipe calls the spawn / status / collect / kill path.